Dmitri is starting his first program that lets an AI app read greenhouse sensor data. His instinct is to write the whole thing, plug it into Claude Desktop, and see what breaks.

For a Model Context Protocol (MCP) server like this, the development cycle runs in two stages. The first is initial development. Dmitri uses the MCP Inspector, an interactive testing UI that connects to stdio or Streamable HTTP servers and invokes their tools, prompts, and resources, for basic testing. During this stage he also implements the core functionality and adds logging points.

The second stage is integration testing. He now runs the server in his target MCP client, the application that will really use it, which for him is Claude Desktop. While it runs there he monitors the logs and checks the error handling, for example what happens when a sensor reading is unavailable.